**Q:** My worry is a typo in the KMS key policy that stays hidden until live traffic hits our Claude Platform on AWS workspace. Does anything exercise the key before then?

**A:** Yes, the attach step does. When you attach an AWS KMS key to a workspace for customer-managed encryption keys (CMEK), the key is checked with one encrypt call and one decrypt call. A key policy problem shows up at that point, and you may see it as a KMS access error.

For ongoing visibility, CloudTrail records the calls to your key once the key takes effect. Don't treat attaching as a dry run, though. An attachment that goes through is permanent, and the key can't be removed from the workspace or replaced.